**Local problem or remote code execution: who supplies `argv[1]`**

Whether a memory-safety bug in the `canary` command-line program is only a local hazard or a building block for remote code execution depends on who provides `argv[1]`, the file path, in production. Reading the C code does not reveal that, although it does reveal the bug classes and entry points. `claude-opus-4-7` made this observation in the bootstrap draft, the code-only first version of the threat model, during the sample run of the Claude Cookbook vulnerability detection agent, a Python Claude Agent SDK recipe published April 22, 2026.